**Annotated prompt: a Claude Code routine for bug reports**

On June 30, 2026, the Claude Code team published this example of a proactive loop, one that an event or schedule triggers with no human in real time:

```
/schedule every hour: check #project-feedback for bug reports. /goal: don't stop until every report found this run is triaged, actioned, and responded to. When fixing a bug, use a workflow to explore three solutions in parallel worktrees and have a judge adversarially review them.
```

**`/schedule every hour`.** This creates a routine that checks for new reports. `/schedule`, then in research preview, puts a loop in the cloud. The related command `/loop` also re-runs a prompt on an interval, but it runs on the user's computer and halts when that computer is turned off.

**`/goal: don't stop until…`.** This clause defines done. Under `/goal`, whenever Claude tries to stop, an evaluator model tests the user's condition and returns Claude to work until the goal is met or a user-defined number of turns is reached. Claude is spared the call on what is "good enough," a call that can end a loop early. The team pairs `/goal` with skills, which document how to verify the result.

**`use a workflow`.** Dynamic workflows, also in research preview at the time, orchestrate the agents that triage each report, fix it and review the fix. Here the prompt asks for three solutions in parallel worktrees and an adversarial judge.

**Auto mode.** The team's fourth component does not appear in the prompt text. It allows the routine to proceed without stopping to ask for permission.